Dmitri activates his admin role each time he needs it, and it works for his usual tasks. When he tries to roll out Claude's slide add-in from the Integrated apps page of the Microsoft 365 Admin Center, though, the deployment fails.

The cause lies in how his role is granted. His organization uses Microsoft Entra Privileged Identity Management (PIM) for admin roles, and the Integrated apps page does not recognize roles activated through PIM, so deploying Claude for PowerPoint fails. Microsoft lists this as a known issue under tracking ID 11126536. The workaround is to deploy from an admin account that has the required role assigned as permanently active, not PIM-eligible. While Dmitri arranges such an account, individual users can still install the add-in themselves from the "Claude for Microsoft 365" listing on Microsoft AppSource.